**Query redaction is best effort**

Query redaction, set with `SELF_HOSTED_AGENT_PROXY_REDACT_QUERY_KEYS` in Claude Code's self-hosted Agent Proxy, masks query values in the checks the proxy sends to Anthropic, on a best-effort basis. It applies to the parameter names you list, so a secret elsewhere in the URL still reaches the check. That includes a secret in the path, one inside another parameter's value, and one sent under a differently spelled name, such as `api-key` when only `api_key` is listed. Keep secrets out of URLs where you can.